The Common Room plugin for Claude depends on the Common Room MCP (Model Context Protocol) server at `mcp.commonroom.io/mcp`, which must be connected and authenticated because it is the primary data source for all plugin functionality. Some features have further requirements. A workspace admin has to turn on sequence enrollment, call lists and CRM export under Settings → OAuth clients → Allowed actions. The `roi-attribution` skill needs Salesforce opportunities mapped into Common Room.